Kofi's team installed the Claude GitHub App for their fintech startup's organization, but Claude in Slack still reports that GitHub returned a 403. Kofi, who handles the Claude side, suspects someone never finished an approval.

The first troubleshooting check for Claude Tag's GitHub access confirms or rules this out. He opens the **GitHub** section at claude.ai/admin-settings/source-control and finds the organization that owns the repository. A working link shows **Connected**. An installation still waiting on a GitHub organization owner shows **Needs permissions**, which is what Kofi sees.

The **Review permissions** control opens the approval on github.com. Because the installation is waiting on an owner of the GitHub organization, Kofi asks the cofounder who holds that role to approve it. If the 403 persists once the row shows **Connected**, he next checks that the repository reaches the channel.